`created_by_me` is an optional boolean query parameter of List Memory Versions, the beta Amazon Bedrock endpoint that lists the version history of a Claude Managed Agents memory store. When it is true, the response contains only the versions that the caller wrote through the API. Its default is false, so a request that leaves it out applies no such restriction.

```http
GET /anthropic/v1/memory_stores/{memory_store_id}/memory_versions?created_by_me=true
```